**Letting the company's own plugins be recommended**

An IT administrator at a logistics firm maintains internal Claude Code plugins, and few engineers know they exist. She has been posting reminders in the team chat. She would like Claude Code's own tips to be able to point people to those plugins, with her deciding which internal catalogs qualify.

Claude Code 2.1.152 (May 27, 2026) added a managed setting, one that administrators control, named `pluginSuggestionMarketplaces`. A marketplace is a source that plugins are installed from. With this setting, admins allowlist the organization marketplaces whose plugins may be suggested through context-aware tips. The administrator adds her firm's marketplace to `pluginSuggestionMarketplaces`, which makes its plugins eligible for those suggestions.